Tomás manages releases for a mobile app. He has a step-by-step checklist that Claude Code should follow on every launch, and he is about to paste it into the project's always-loaded instructions file, `CLAUDE.md`.

Anthropic's June 18, 2026 article "Steering Claude Code" advised against that. It said that procedural instructions, such as deploy workflows, release checklists or review processes, belong in a skill rather than in `CLAUDE.md`. A skill is a folder in `.claude/skills/` with a `SKILL.md` file holding a name, description and body. Only the name and description load at session start, and the body loads on invocation, while every line of a root `CLAUDE.md` costs tokens all session. Claude Code ships with skills, and users can also write custom ones, so Tomás can turn his checklist into his own.